**I assumed declining an action would end the run, so I planned to use it as my stop button. Will that work?**

It won't stop the run. In the beta computer toolset for the Python and TypeScript Claude SDKs, `confirm` is the callable you pass to approve or refuse calls. A refused call gets an error result, and the run continues from there.

Claude learns about the refusal through that result. For a refused `type` call, it reads:

`The user did not grant permission to run 'type'. Do not retry it unless the user asks you to.`

The refusal answers that call, and later calls can still arrive. Because the SDK runs every call that your `confirm` approves, the callback has to keep judging whatever comes next.